**Was the token accepted on this Compose install?**

After pointing a Docker Compose deployment of a Claude Enterprise MCP tunnel at a forward proxy, you can read Anthropic's acceptance of the connect token from the tunnel client's log. Success looks like `relay authenticated` lines that carry your route names, with `at capacity` nowhere in the output. Change to the deployment directory first, then filter the log of `tunnel-client`:

```bash
docker compose logs tunnel-client | grep -E "relay authenticated|at capacity"
```